Tool traffic to a mining company's equipment-log MCP server has a working route in its MCP tunnel, yet OAuth sign-in from Claude Enterprise fails. The developer wants to know where Claude gets the URLs that it tries.

By default, Claude reads them from two metadata documents: the authorization server's metadata, and the MCP server's `/.well-known/oauth-protected-resource`. Sign-in fails in two situations. A private authorization server may list internal hostnames, which is usual and is what happened here. Or a public authorization server may have a source-IP allowlist that blocks Anthropic's outbound IP addresses.

Either situation is fixed with one of two methods. **Tunnel OAuth configuration** keeps the URLs in a connector setting and leaves the documents as they are. **Split metadata** makes the documents list one hostname for browsers and a tunnel hostname for Claude. The developer picks one method and completes only that one.